**Q: New to on-call rotations here. In Anthropic's Claude setup, does the next engineer catch up by reading lessons.md?**

That file has a different reader. In the CI on-call setup that Anthropic's Sachin Malhotra described on August 18, 2026, lessons.md is the journal that Claude keeps for itself, a running log of resolved incidents that it reads at the start of each investigation. For people, the team has handoff reports produced every Monday. Claude, working through Claude Tag, writes daily and weekly summaries so that one member of the team can pick up where another left off.